**Making Claude Code slash commands that combine well**

For several slash commands to be assembled into a larger workflow, four qualities are recommended. No command should rely on another's internals, which is termed loose coupling. Inputs and outputs should follow consistent formats, termed standard interfaces. Every command should do a single thing well (single responsibility), and the set should work together easily (composable design). The command-development skill of the plugin-dev plugin, in the anthropics/claude-plugins-official repository, groups these under command composition best practices in advanced-workflows.md.